# Decision guide: is the compiled-policy moderation pattern right for the job?

Anthropic's claude-cookbooks repository includes a content policy enforcement cookbook built from three parts. A compiler uses Claude to turn policy clauses into rules, an extractor uses Claude to read each submission into typed fields, and a rule engine written in plain Python applies the rules and issues the verdict. The cookbook's README sorts moderation jobs into three cases.

**Is the job standard detection of a single category?** Detecting CSAM or violence are the README's examples. It calls the pattern the wrong tool for such work and names dedicated classifiers as the right choice.

**Is the job a one-off classification with no policy changes to manage?** The README considers the pattern overkill in that case, since a single classification prompt does the job.

**Does the job look like ongoing enforcement of a written policy?** The README lists four conditions under which the pattern fits:

- The policy belongs to you, and it changes often.
- Submitters or auditors have to be given an explanation of each verdict.
- The same content is checked again across placements or across policy versions. A placement is where the content appears, and rules can be scoped to one, as in "only in New Jersey".
- The policy's owners are not engineers.

Parts of the design line up with these conditions. The engine returns a trace showing which rules fired and why, which supplies the explanation. Because the engine makes no model calls, re-checking content under a different placement or a new ruleset version costs nothing.